Two `tool_choice` types in the Claude API produce forced tool use: `tool`, which names the specific tool Claude must call, and `any`, which requires a call but lets Claude pick the tool. Either way, Claude calls a tool even when it could have answered directly. Claude Fable 5.2, Fable 5.1, Mythos 5.2, Mythos 5.1, Opus 5.6, Opus 5.5, Sonnet 5.6 and Sonnet 5.5 answer both types with a 400 error. On models that do accept forcing, such as Claude Opus 5, manual extended thinking (`thinking: {type: "enabled"}`) causes an error.